How the work is divided, who does it, and how it is controlled are the three things that make up a firm's operating model, in Anthropic's account of AI adoption among investment and trading firms. Anthropic says that the firms furthest along on the adoption curve started with AI pilots at the edges of their processes and have since moved to rebuilding that operating model. The claim appears in the guide "The AI investment firm".